Within hours of Anthropic shipping a new model version, one financial research startup has already benchmarked it. The benchmark shows the team exactly where its pipeline stages got better, where they regressed and where prompts need adjusting. Anthropic reported this practice in April 2026 in its series "How startups build with Claude," and the startup in question is Kepler.